When a company does not disclose EBITDA, the figure is derived by adding depreciation and amortization (D&A) to EBIT. It then takes its place among the other lines: total revenue and any disclosed segment revenue, cost of revenue, gross profit, R&D, Sales & Marketing and G&A expenses, EBIT, interest, other income/expense, pre-tax income, income tax with the tax rate, net income, and basic and diluted EPS and share counts. All of these belong on the "Historical Income Statement" sheet specified in Task 2 of the initiating-coverage skill in anthropics/financial-services.